A grant-writing assistant for a nonprofit needs to file drafts in Notion from its Claude Managed Agents sandbox. The developer opened `api.notion.com` in the environment's network settings, but the vaulted key was copied from another project and lists a different host. Requests fail.

Two separate layers must both cover the domain. On the `environment_variable` credential, `networking.allowed_hosts` decides which requests use the secret, meaning where the sandbox's placeholder is replaced by the real key. The environment's networking decides which requests are allowed at all: either it is `unrestricted`, or the host appears in the environment's own `allowed_hosts`. A domain missing from either layer makes the secret-substituted request fail.

Here the environment is already right, so the credential needs this:

```json
"networking": {
  "type": "limited",
  "allowed_hosts": ["api.notion.com"]
}
```

The reverse mistake fails too, because listing a host on the credential doesn't make it reachable.